**I've got an Admin API key with `read:plugins`. I figured I could set `organization_id` to a sister organization and read its Plugin versions too, but it fails. Why?**

Your key isn't the kind that can read across organizations. On the Plugins API's Get Plugin Version endpoint (`GET /v1/organizations/plugins/{plugin_id}/versions/{version}`), only a `read:org_audit` or `read:compliance_org_data` key created for all of a parent organization's linked organizations can point `organization_id` at a child of that parent. Every other key, including one with just `read:plugins`, may pass only the ID of its own organization. Naming any other organization returns a 404. The Plugins API itself is available only to Claude Enterprise organizations that don't have HIPAA readiness enabled.